# How to claim and manage a Team plan's pooled API credit

A Claude Team plan comes with monthly credits for building on the Claude Platform. Members don't claim them individually. The credits for all seats are pooled, and one Owner or Primary Owner makes a single claim for everyone.

1. **Work out the amount.** Count $20 for each Standard seat and $100 for each Premium seat. Three Standard seats and two Premium seats come to $260 a month. The pool never exceeds $500 a month.
2. **Settle on one Claude Console organization.** The credit can't be divided among several organizations, so pick the one where the team will build. You can't change the link yourself later; that requires contacting support. You need the Owner, Admin, or Billing role in that organization.
3. **Link it.** On claude.ai in a web browser, open **Organization settings > Billing**, find the **API credits** section, and select "Link organization." Choose the organization, review the Supplemental Credit Terms, and complete the link. New subscribers can claim after seven days on an eligible plan.
4. **Decide who can spend how much.** Any person holding an API key in the linked organization draws on the same balance. Set workspace spend limits in the Console if you want to restrict usage by project or by teammate.
5. **Revisit the figure when seats change.** The pool is recalculated from the plan's seats each time credits are deposited. If the $260 team adds a third Premium seat, the following cycle's deposit is $360.